An IT generalist at a nonprofit looks after the connections between the organization's systems. He has an old notification address to remove from the hiring system and a new one to register, and he asks whether the Claude connection that his colleagues use for Breezy Hire has anything for that job.

It has two relevant tools. A webhook endpoint is an address to which a system sends notifications, and Breezy HR MCP, the Claude marketplace plugin that connects Claude directly to a Breezy Hire instance, includes this pair:

- `create_webhook_endpoint`
- `delete_webhook_endpoint`

As the names indicate, one creates an endpoint and the other deletes one, which matches the two halves of his task. These webhook tools appear in the plugin's tool list alongside tools for adding and retrieving candidate and position data, such as `add_candidate` and `get_position`.